**`anthropic.custom_tool_use list_issues` between two turns**

`anthropic.custom_tool_use list_issues` is an example of the OpenTelemetry span for a custom tool run in a Claude Managed Agents trace, and it falls between two `anthropic.session.turn` spans. The first turn ends with the stop reason `requires_action` once the model asks for the custom tool. The Anthropic SDK's session tool runner then runs `list_issues` and sends the result with `sessions.events.send`, which starts the second turn. Spans from your own code can sit inside the tool span.